A beekeeping-supply shop has a plain text guide for answering hive-equipment questions. Its developer is ready to hand the guide to Claude as a reusable package, but the file begins directly with instructions and carries no label saying what it is.

As an Agent Skill on Claude Platform, the guide goes in a file called `SKILL.md`, and that file needs YAML frontmatter, a block of metadata fields. Exactly two fields are required there: `name` and `description`.

```yaml
name: answering-hive-questions
description: Answers questions about hive equipment. Use when a customer asks about frames, smokers or feeders.
```

These two values are the Skill's metadata, the part that is pre-loaded at startup. The rest of `SKILL.md` is read only when the Skill becomes relevant, so neither field can be left out.